`JSON.ExtraFields["my_field"].Raw()` is the lookup that the Anthropic Go SDK offers for a Claude API response property that has no typed struct field. The bracketed string is the property's name, and `Raw()` hands back its raw JSON as a string. Here `message` is the response struct that `client.Messages.New()` returns, and `my_field` stands in for the real name:

```go
message, err := client.Messages.New(context.TODO(), anthropic.MessageNewParams{
	Model:     anthropic.ModelClaudeOpus5_6,
	MaxTokens: 1024,
	Messages: []anthropic.MessageParam{
		anthropic.NewUserMessage(anthropic.NewTextBlock("What is a quaternion?")),
	},
})
if err != nil {
	panic(err)
}
fmt.Println(message.JSON.ExtraFields["my_field"].Raw())
```